**Q: How do I run the renewal-tracker skill, and what options does it take?**

The renewal-tracker skill, part of the commercial-legal plugin in Anthropic's claude-for-legal repository, is invoked as a slash command. With no arguments it lists upcoming cancel-by deadlines, meaning the last dates on which notice can stop a contract from renewing. Adding `--days N` changes how far ahead it looks, and `--missed` runs what the skill calls Mode 4, a list of cancel-by deadlines that passed without a recorded cancellation.

```
/commercial-legal:renewal-tracker
/commercial-legal:renewal-tracker --days 180
/commercial-legal:renewal-tracker --missed
```

The second line widens the window to 180 days, and the third checks for lapsed windows.